**Consultant here, working with three clients who each use Claude Platform on AWS. Is there a quick way to hop between them once I'm in the Claude Console?**

There isn't. The Claude Console does not support organization switching for Claude Platform on AWS, so you can't move from one client's organization to another within a session.

Each change means signing out of the Claude Console and reauthenticating through the AWS Console, using the IAM role for the AWS account of the organization you want. Console access on Claude Platform on AWS is federated through AWS IAM, so you'll need a suitable role in each client's account and will repeat the sign-out and sign-in steps whenever you change clients.